A hobbyist building a family-history site has her Google Cloud project ready and wants a first reply from Claude in Python before she wires up ancestor biographies. She is unsure what the client needs in order to start.

The Anthropic Python SDK's `AnthropicVertex` client, installed with `pip install -U "anthropic[vertex]"`, calls Claude Models on Google Cloud (Google managed). It is constructed with `project_id` and `region`; `"global"` selects the global endpoint.

```python
from anthropic import AnthropicVertex

client = AnthropicVertex(project_id="MY_PROJECT_ID", region="global")

message = client.messages.create(
    model="claude-opus-5-6",
    max_tokens=1024,
    messages=[{"role": "user", "content": "Hey Claude!"}],
)
print(message)
```

No credential appears in the code because the client authenticates with Application Default Credentials, which may need `gcloud auth application-default login`. This call targets Claude Opus 5.6, so it returns a 403 error unless her project has data sharing turned on or zero data retention approved for that model.